**How do I update an external key when using Claude through Google Cloud?**

*Our setup is the Anthropic-managed option on Google Cloud. Which URL and token does the update need?*

On Google Cloud (Anthropic managed), the Update External Key request goes to `claude.googleapis.com` under your project's path, and it authenticates with a bearer token printed by `gcloud auth application-default print-access-token`:

```bash
curl https://claude.googleapis.com/v1/projects/$ANTHROPIC_GOOGLE_CLOUD_PROJECT/locations/global/claudeOrganization/invoke/v1/organizations/external_keys/$EXTERNAL_KEY_ID \
    -H 'Content-Type: application/json' \
    -H 'anthropic-version: 2026-10-21' \
    -H "Authorization: Bearer $(gcloud auth application-default print-access-token)" \
    -d '{}'
```

Add the fields to change inside the `{}` body; omitted ones keep their values. `display_name` is always editable, `geo` and `provider_config` lock once a workspace references the config, and a Google Cloud key's provider and `key_name` cannot be changed at all.